Priya, a graduate student, adds a new folder inside a part of her Windows profile that her sandboxed scripts can read. The neighbouring folders open fine, but the new one does not.

Some directories in the profile read grant of Anthropic Sandbox Runtime (srt) on Windows (alpha) are granted child by child rather than whole. A new item in such a directory becomes readable only at the next refresh of the grant. A refresh needs the running sessions closed, because srt changes the grant only while none of the user's sandbox sessions or commands is running, which keeps each session's view of the profile fixed from start to end. Priya closes her sessions and then refreshes:

```
srt-win profile grant
```

If she leaves one running, the command writes nothing and fails with an error such as `profile_grant_blocked_by_session`.